**Q: I'm an Owner and I turned off Organization-wide sharing. That keeps Claude Tag artifacts inside their original Slack channel, correct?**

No, the toggle is narrower than that. An artifact is a claude.ai-hosted page that a Claude Tag session publishes. Channel members with a Claude account in your organization can share it with other people in the organization, or with the whole organization.

The **Organization-wide sharing** toggle in **Organization settings > Artifacts** controls the whole-organization option, so switching it off removes that choice. A channel member can still share the page with another channel that both they and Claude are in, and public channels count.